# Troubleshooting: a session isn't showing in the Claude Code VS Code extension

**Symptom:** a conversation you remember isn't in Session history (the button at the top of the chat panel) or in the sessions list (the Claude icon in the Activity Bar).

## A filter is on

Claude Code v2.1.271 and later can filter the Activity Bar sessions list. The funnel icon opens **Filter by status**, where you check states such as **Needs input**, **Working**, or **Completed**. While any filter is on, archived sessions are hidden. Turn filters off first.

## The session was archived

Sessions move to the archive when you click their archive icon, and also automatically once they've gone 14 days without activity. Open sessions, unread sessions, and sessions in a group are exempt from automatic archiving. With filters off, expand **Archived sessions**, hover over the entry, and click **Unarchive session**. To use a different number of days or stop automatic archiving, change the `archiveInactiveSessions` setting. Automatic cleanup deletes archived sessions too, after 30 days by default, so an older one may be gone.

## The session began on claude.ai

Look in the **Cloud** tab of either list (the **Web** tab before v2.1.333). Continuing a cloud session requires being signed in with a claude.ai subscription. Selecting it downloads a copy of the history, and your later changes aren't synced to claude.ai.

## The Cloud tab lists other sessions but not yours

Check which folder is open. When that folder is a GitHub repository, the tab is limited to that repository's sessions.

To make a recovered session easier to spot, hover over it in the sessions list and click the rename icon.